One added keyword broke the verse generator of a greeting-card shop. Its developer wanted customers to watch a birthday rhyme appear gradually, guessed that a flag on the existing Claude API call would do it, and wrote this in Ruby:

```ruby
client.messages.create(
  model: :"claude-opus-5-6",
  max_tokens: 64000,
  messages: [{ role: "user", content: "Write a birthday rhyme" }],
  stream: true
)  # raises ArgumentError
```

The error points at the choice of method. The Anthropic Ruby SDK raises `ArgumentError` when `client.messages.create` receives `stream: true`, because streaming (receiving a reply in pieces during generation) has a method of its own. Switching to `client.messages.stream` fixes it:

```ruby
stream = client.messages.stream(
  model: :"claude-opus-5-6",
  max_tokens: 64000,
  messages: [{ role: "user", content: "Write a birthday rhyme" }]
)

stream.text.each { |text| print(text) }
```

The returned stream object carries the helpers, including `text` for the pieces of the rhyme.